# Side by side: local session coverage with and without HIPAA readiness

HIPAA readiness is an organization-level option, and enabling it narrows what the Compliance API's local session endpoints (`/v1/compliance/apps/sessions/local`) return to a Claude Enterprise organization. The table covers five products, each with the `product_surface` value that names it in responses.

| Product | `product_surface` | Coverage | Returned without HIPAA readiness | Returned with it |
| --- | --- | --- | --- | --- |
| Claude Code in the terminal, Claude Desktop, or an IDE extension | `claude_code` | Stable | Yes | Yes |
| Cowork in Claude Desktop | `cowork` | Stable | Yes | Yes |
| Claude Science desktop app | `claude_science` | Beta | Yes | No |
| Claude in Chrome classic side panel and scheduled shortcuts | `claude_in_chrome` | Beta | Yes | No |
| Add-ins for Google Docs, Sheets, and Slides | `office_agents/google_docs`, `office_agents/google_sheets`, `office_agents/google_slides` | Beta | Yes | No |

With HIPAA readiness enabled, local results are limited to Cowork and Claude Code, and every other product's local sessions are omitted. Captured session content is then stored for 30 days.

Three cautions apply when reading the table:

- The Claude Code "Yes" has exceptions in either column. Sessions that use a Claude Console Developer API key, or that run through a third-party cloud platform such as Amazon Bedrock, Claude Models on Google Cloud (Google managed), or Microsoft Foundry, are not returned.
- The Chrome row describes local sessions only. A Claude in Chrome conversation can instead be a remote session or a chat.
- In an organization without HIPAA readiness, a bare `office_agents` value may appear. It does not name the app, and it can originate in the Google add-ins or in Claude for Microsoft 365.